**Librarian-style requests in Claude**

A researcher may want a lab's complete publication output, the recent reviews that are open access, or the papers on a topic that have drawn the most citations since a chosen year. Requests of this kind are the examples offered for a Claude connector whose listing compares its way of searching the literature to a librarian's. The connector in question is OpenAlex, named for the free scholarly index that it queries.